# Three Blast Radius reports compared: deletes, force pushes and migrations

The Blast Radius mod for Claude Code holds a risky shell command and builds a report of its effects before the user chooses Proceed or Cancel. It ships with no packages, environment variables or configuration. Its measuring is done by programs already on the machine: `bash`, `git`, `find` and `du` must be on the `PATH`, and migrations need the project's own tool. Each kind of report gets its data differently and has its own caveats.

| | `rm` | Force push | Migration |
|---|---|---|---|
| Reports | Files to be deleted, first 10 listed | Remote commits the push would drop | Pending migrations |
| Data from | `find` for counts, `du -k` for sizes | The last fetch of the remote branch | The tool's status command, such as `python3 manage.py showmigrations` |
| Caveat | Count is approximate | Assumes `origin` if no remote is named | Project code loads before you decide |

For `rm`, sizes mean space on disk, to the nearest kilobyte. The count can run high, because a path matched twice counts twice, or low, because a file name with a line break is skipped. Measuring a very large tree can take a few seconds.

A force-push report depends on your most recent fetch. If the remote branch has not been fetched, the mod cannot list the dropped commits, and it tells you so.

The migration report has a side effect to keep in mind. Running the status command loads your project's code while the held command is still waiting for an answer. When that status command fails, the pane states that it couldn't list the migrations.